**Q: Halfway through hooking the Claude Office add-in up to Bedrock, creating the OIDC provider failed with `EntityAlreadyExists`. Did I break something?**

Nothing is broken. In the claude-for-msft-365-install Bedrock setup, that error from `aws iam create-open-id-connect-provider` means a provider for that issuer already exists, which is fine, and the `ClaudeBedrockAccess` role will trust it. You can also work out its ARN, because the ARN is deterministic:

```
arn:aws:iam::<account>:oidc-provider/<issuer>
```

The issuer here is `login.microsoftonline.com/<TENANT_ID>/v2.0`, built from your Azure tenant ID. One thing is left to check: the existing provider may not list the client ID of the app that the add-in signs in as. Add any client ID it lacks with `aws iam add-client-id-to-open-id-connect-provider`.